**`/etc/claude-desktop/managed-settings.json`**

`/etc/claude-desktop/managed-settings.json` is the single JSON file that supplies managed configuration to Claude Desktop on third-party (3P) on Linux. Linux has no per-user managed location. Configuration for an individual user goes through the in-app configuration window, opened with **Developer → Configure Third-Party Inference…**, which writes to the local directory `~/.config/Claude-3p/configLibrary/`.